**Kickoff checklist for a Claude legal summarization project (Python)**

Work through these items before writing the application. The running example is a set of sublease agreements.

**1. Confirm the need.** A strong indicator that Claude fits is a high volume of documents that must be reviewed efficiently and affordably. Manual review at scale is slow and expensive, and Claude can process and summarize large amounts of legal text rapidly. The savings in time and cost are particularly valuable in due diligence, contract analysis and litigation discovery.

**2. Write down what to extract.** For subleases, the key points can be held in a Python list:

```python
details_to_extract = [
    "Parties involved (sublessor, sublessee, and original lessor)",
    "Property details (address, description, and permitted use)",
    "Term and rent (start date, end date, monthly rent, and security deposit)",
    "Responsibilities (utilities, maintenance, and repairs)",
    "Consent and notices (landlord's consent, and notice requirements)",
    "Special provisions (furniture, parking, and subletting restrictions)",
]
```

**3. Choose success criteria.** Consider six of them: factual correctness, legal precision, conciseness, consistency, readability, and bias and fairness.

**4. Identify the readers.** Readability means clear text that is easy to understand, and its demands depend on the audience. If the summaries go to building managers who are not legal experts, they should contain no legal jargon that could confuse those readers.

**5. Plan a check for balance.** The bias and fairness criterion requires an unbiased, fair depiction of the legal arguments and positions. For a sublease, a reviewer can check that neither the sublessor's position nor the sublessee's is slanted.

**6. Read an existing implementation.** The summarization recipe in the Claude Cookbook, at https://platform.claude.com/cookbook/capabilities-summarization-guide, shows an example of legal summarization that uses Claude.